Priya has just taken over IT at an architecture firm. Colleagues type `@Claude` in Slack and get answers, and she wants to know what ties their Slack to the firm's Claude account before she changes anything.

The product is Claude Tag, and the link is called a workspace pairing. A pairing connects one Slack workspace, or one Slack Enterprise Grid, to a Claude organization so that `@Claude` can run there. Her predecessor created the firm's first pairing during Claude Tag setup, which is where every organization's first pairing comes from. Priya can see it at **Claude's access > Channels > Slack** (https://claude.ai/admin-settings/claude-tag/channels/slack), in the **Connected workspaces** list on the **General** tab. Further workspaces are added from that same list.